**Values of `inference.provider`**

`inference.provider` accepts five values on a self-hosted Claude Managed Agents server, and each pairs a destination for model calls with a credential.

| Value | Destination | Credential |
| --- | --- | --- |
| `anthropic` (default) | Claude API | `ANTHROPIC_API_KEY` |
| `bedrock` | Amazon Bedrock | Your AWS credential |
| `vertex` | Claude Models on Google Cloud (Google managed) | Google Application Default Credentials |
| `foundry` | Microsoft Foundry | Foundry API key or Microsoft Entra ID |
| `gateway` | A model gateway that you run | A key or token that the gateway accepts |